# Maintenance checklist: repairing a state config or adding a source

Two upkeep jobs recur in the fraud-detection skill of Anthropic's `anthropics/healthcare` repository. Both follow the same arc in REFERENCE-DATA.md: do the work, then record it in the file that the next run or maintainer will read.

## Job A: a state Medicaid policy fetch has failed

The file to repair is the state's config, `state-policy/<st>.json`.

- [ ] Read `siteArchitecture` to learn what kind of site you will meet.
- [ ] Visit the `index` URL, which usually still resolves, in Chrome using `mcp__claude-in-chrome__navigate` and `get_page_text`.
- [ ] When that URL is also dead, web-search `<state> Medicaid provider manual` and look for the agency domain, which remains stable while paths move. Known examples are health.ny.gov, tmhp.com, ahca.myflorida.com, mmis.georgia.gov and hca.wa.gov. Consult `CRAWL.md` for the complete re-discovery procedure.
- [ ] Record the outcome in place: a new `docs[].url` and a bumped `lastVerified`.

## Job B: a new reference source is needed

The file to extend is `fetch-reference.js`, whose `SOURCES` list defines what gets fetched and ingested.

- [ ] Append an entry with `name`, `url`/`title`, `out`, `note` and `ingest:{table, glob, opts?, select?}`.
- [ ] Keep the ingest spec to `{table, glob}` if the header is clean.
- [ ] For a messy header, prefer a `preprocess` hook that writes a clean CSV over stacking `read_csv` options.
- [ ] Try the `read_csv` options on already-cached files, without downloading again:

```
node scripts/fetch-reference.js <q> <name> --ingest-only
```

- [ ] Note the source's quirk in `scripts/CLAUDE.md`.
- [ ] Add the detector mapping to REFERENCE-DATA.md.